# IP Allowlisting in Claude Enterprise

An IP allowlist is a list of approved network addresses. Traffic from an address on the list is accepted, and traffic from any other address is refused. Claude offers this control as IP allowlisting, and it is available for Enterprise plans only.

## What the feature is for

With IP allowlisting, the administrators of a Claude Enterprise plan decide which IP addresses can access Claude through their organization. Requests can then be made only from approved network locations. The allowlist is an additional layer of security, one based on where a request comes from.

## How the check works

Once the feature is enabled, Anthropic validates the source IP address of every authenticated request against the allowlist configured for the organization. There are two possible outcomes:

- The source address is on the allowlist, and the request passes the check.
- The source address has not been added to the allowlist, and the request is blocked.

Because the validation applies to every authenticated request, being an authenticated member of the organization is not enough. The request also has to originate from an allowlisted address.

## How addresses are written

The allowlist supports CIDR ranges. A CIDR range describes a whole block of addresses as a base address followed by a slash and a prefix length. Two examples of the notation:

```
10.0.0.0/8
2001:db8::/32
```

One range can therefore stand for many addresses at once.

## A boundary to know

Artifacts that are shared outside the organization aren't limited by the allowlist. External sharing of artifacts has its own settings in Organization settings > Artifacts.